None of the analysts in Renee's bureau can sign in to Claude this morning. Renee owns the bureau's organization in Claude for Government, and her first thought is to review seats and products until something starts working again.

The **Readiness** page in the organization admin portal (**Settings > Readiness**) lists what the organization needs before members can use Claude. If **Activate the organization** is unfinished there, the organization has been deactivated. That explains the symptom, because members of an inactive organization cannot sign in. It also means her plan would go nowhere: while the organization is inactive, none of the other readiness checks can be cleared, including those for seats and products. Anthropic clears this check, so Renee's next move is to take it up with Anthropic and return to the remaining steps once the organization is active.